Reckless disregard of the probability of causing severe emotional distress counts alongside intent to cause it as the mental-state element in one tort template of Anthropic's litigation-legal plugin. Three further elements complete the list: conduct that is extreme and outrageous, distress that is severe, and causation that is both actual and proximate. The claim-chart skill cites Restatement (Second) of Torts § 46 for this four-part baseline, which remains subject to controlling jurisdictional law, under the heading intentional infliction of emotional distress.